A student named Tobias is building a recipe app for a class project with Claude Code. He has typed only a dozen short messages, yet the session seems to be running low on room. He cannot see how so few words could use up so much memory.

His messages are only one part of what fills the context window, which is the finite space Claude can hold in its working memory. Four kinds of activity take up that space in Claude Code: each prompt or message Tobias sends, each file Claude reads, each command or tool call Claude runs, and each tool call result that comes back. When Claude opened his source files and ran his tests, all of it counted.

To see where the room went, Tobias can run `/context`, which lists the categories using the most space.